An infrastructure checklist for a laundromat chain's customer chatbot was copied from a team that uses Claude Platform directly. This chatbot runs on Claude Platform on AWS, and its developer wants to confirm which steps will start a log of Anthropic personnel viewing a workspace's data.

That log is Access Transparency, delivered as `anthropic_access` events in the Compliance API Activity Feed. With Enterprise Frontier Safeguards (EFS) or Enterprise Data Controls (in beta on Claude Platform), two actions turn it on automatically on Claude Platform on AWS: attaching a customer-managed key to the workspace, or turning on EFS for it.

Turning off Anthropic Human Review is not a separate trigger on this platform, where using EFS is the only way to turn that review off. Access Transparency turns on one workspace at a time, so each workspace needs its own action, and the developer can't turn it off afterward.